**Q: Which metadata fields tell others that my MCP Authorization Server takes ID-JAGs? Is it just the grant type?**

Two fields are involved. To advertise support for MCP Enterprise-Managed Authorization, where clients present an ID-JAG (Identity Assertion JWT Authorization Grant) from the enterprise identity provider, add one value to each of these in your metadata:

```json
{
  "authorization_grant_profiles_supported": ["urn:ietf:params:oauth:grant-profile:id-jag"],
  "grant_types_supported": ["urn:ietf:params:oauth:grant-type:jwt-bearer"]
}
```

The URNs look alike, so check the pairing: the `grant-profile:id-jag` value goes in `authorization_grant_profiles_supported`, and the `grant-type:jwt-bearer` value goes in `grant_types_supported`. The latter is the grant clients use at your token endpoint to exchange an ID-JAG for an access token.